**API, CLI or MCP: which one should a serious agent integration end up with?**

All three, in Anthropic's view. Its April 22, 2026 post "Building agents that reach production systems with MCP" says mature integrations will ship each path for a different role. The API serves as the foundation. A CLI (command-line interface), which the agent runs in a shell, covers local-first environments. MCP, the Model Context Protocol, covers cloud-based agents by giving them a server that exposes the system's capabilities through a common protocol. So the question for a mature product is less which path to pick than which environment each one serves.